**Where is the task ID in MCP's task-created notification?**

*Parsing `notifications/tasks/created` per SEP-1686. `params.taskId` doesn't exist. Where's the ID?*

It sits in `_meta`. In SEP-1686 (Model Context Protocol Tasks proposal, created 2025-10-20), this notification has otherwise empty params, and the ID travels under the `modelcontextprotocol.io/related-task` key:

```json
{
  "jsonrpc": "2.0",
  "method": "notifications/tasks/created",
  "params": {
    "_meta": {
      "modelcontextprotocol.io/related-task": {
        "taskId": "786512e2-9e0d-44bd-8f29-789f320fe840"
      }
    }
  }
}
```

Read `taskId` from that object. The receiver sends the notification when it creates a task, to show that polling can begin. The same related-task key is required on every request, response and notification tied to a task. SEP-1686 is kept as a historical record of the experimental tasks feature in the `2025-11-25` specification, and later protocol changes are not part of it.